Once a vulnerability scan of git changes, individual files or a full project has produced results, those results can be given detailed AI-driven analysis. To allow that, one plugin in the Claude marketplace publishes its findings as Model Context Protocol (MCP) resources. This is how Black Duck Security Scanner delivers results; its listing notes that the source content it scans goes to Black Duck's remote analysis endpoint for processing.